**Q: Claude Code won't attach a file from `node_modules` to a web form in Chrome. It's small and I have read access. What gives?**

The likely cause is hard links. When uploading files to web pages through Claude Code's Chrome integration, Claude refuses any file that has multiple hard links, meaning that several directory entries point to the same file. This is common inside package-manager stores like `node_modules`.

The workaround is to copy the file and ask Claude to upload the copy. If the copy fails too, check the other causes: a permission rule denying `Read` access, the 10 MB total limit per upload, or, in Claude Code v2.1.293 or later, a name or folder that credentials are kept under.